# Questions a budget owner asks before funding Claude API cost tests

**Why does a project meant to save money need money?**
Every validation run calls the Claude API and is billed. An effort sweep, which tests one workload at different effort settings, means several configurations at several trials each. A small eval is estimated as inputs × configs × baseline cost per task. The plan is presented once with its total runs and cost, and runs inside the approved budget need no further sign-off.

**How many test cases are we paying for?**
That depends on the decision. About 20-30 real requests, frozen so that they never change, can settle whether one cost change stays, as long as trials are repeated until the result stands clear of noise. The final production cutover is held to the published bar: around fifty cases and at least five trials per configuration. One case flipping decides nothing at either size.

**Does grading add to the bill?**
Only one method adds API spend. Outputs can be diffed against golden answers, scored by a person on a short rubric, or put through an automated checker (tests pass, JSON validates, required fields are present). The cheapest fit for the workload wins. A model-graded judge is acceptable when nothing cheaper exists, and its cost needs approval too.

**What is the separate shadow-run request?**
After the eval picks a winner locally, that configuration runs alongside production on live traffic before cutover. Production spend roughly doubles while this lasts, so it is approved on its own.

**When do we see the savings?**
They are confirmed in the usage and cost reports after cutover, while the eval keeps running. Confirmation works only for attributable traffic, and an API key shared with other workloads can rule it out.